Devon handles operations for a chain of three bike repair shops. His wish list is mixed: a way for customers to reserve a repair slot, a place to bring new mechanics up to speed, and an overview of the business for the owner. He wants to know whether one tool is meant for all three.

Jotform App Builder is a connector for creating no-code apps in Claude, and its Claude marketplace listing names a wide range of use cases. They include internal tools, team workspaces, CRM apps, event apps, school apps, customer portals, employee onboarding, event registration, booking systems, product catalogs, service directories, membership communities and business dashboards.

Each of Devon's items appears there. Repair slots fit booking systems, preparing new mechanics fits employee onboarding, and the owner's overview fits business dashboards. According to the listing, he starts by describing the app he wants.